**How active tool search behaves (Claude Agent SDK)**

While tool search is active in the Claude Agent SDK, tool definitions are withheld from the context window. In their place the agent gets a summary of the tools that are available. When a task requires a capability that isn't loaded yet, the agent runs a search, and by default up to five of the most relevant tools are then loaded into context.